**Decision guide: which Claude Code 2.1.221 changes apply to your platform**

Several changes in Claude Code 2.1.221 (August 4, 2026) were tied to one operating system, editor or cloud provider.

**Linux or WSL, with sandboxed commands that need a credential file.** Use `mode: "mask"`, added in this release. The command sees a sentinel copy in place of the secret, and the sandbox proxy swaps the real value in when traffic leaves. Mask the entire file, or supply an `extract` regex to mask only the spans it captures.

**macOS, same need.** File masking is not available in the same way: it falls back to `deny`. A configuration that works on a Linux machine therefore behaves differently on a Mac.

**Windows, with security prompts at launch.** If an endpoint security tool that gates `powershell.exe` prompts during startup, update to 2.1.221 or later. That release stopped spawning PowerShell to read process creation times and used a native kernel32 call.

**VS Code, with too much tool output in the chat.** Turn on Focus view, which this release added to the extension. It hides tool activity behind an expandable summary for each turn and keeps a live indicator of the running tool. Toggle it from the chat menu, with `Ctrl+Alt+F`, or with the "Claude Code: Toggle Focus view" command.

**Google Vertex AI, wanting tool search.** Choose a Claude 4.5-generation or newer model, the range for which 2.1.221 re-enabled it.